A customer success manager must explain to a client when a deal counts as started by reps and when it was merely helped along. The roi-attribution skill in the Common Room plugin proposes a definition for the user to confirm or edit, and these lines of it draw that distinction:

```yaml
match: Account domain (cf_…) = action's company domain, else contact email domain
sourced_actions: recordsAddedToSep to [sequence destinations]   # and/or tasksMarkedDone
influenced_actions: [contactsResearched, recordsActioned]
timing: { sourced: first sourced action before opp created, within 90 days;
          influenced: any action before close }
```

Under this proposal, a deal is sourced when the first sourced action came before the opportunity was created, within 90 days. It is influenced when any action came before close. Accounts match on company domain, with the contact email domain as the fallback.